**10, 60 and 20 minutes: timing in the weather-week example**

Three intervals govern the checkout weather routine, a health-status job in the fictional weather-week example from Anthropic's GitHub repository anthropics/oncall-kit. Ten minutes is the firing interval. Sixty minutes is the target gap between full cycles when things are quiet, and that target shrinks to twenty minutes while an incident stays open, as happens once INC-371 is declared. A firing that arrives before the target gap has passed ends in an early exit. The mechanism that enforces these targets is called the cadence guard.